No handler to write and no `tool_result` to send back: that is what a server-side tool means for client code on the Claude API, because the work does not pass through the application. A developer who wants a second model advising the request's main model gets this arrangement from the advisor tool. It is a beta feature, and the advisor model must be greater than or equal to the main (executor) model or the request returns a 400 error.